**Q: I'm fairly new to analytics and a bit lost. My GA4 reports credit different sources depending on which one I open, and Ads reporting says something else again. Can the Automations.app plugin for Claude help me make sense of it?**

One skill addresses that problem. The Google Analytics Skills – Automations.app plugin in the Claude marketplace includes `ga4-attribution-comparison`, which explains the differences among four views: event attribution in Google Analytics 4 (GA4), session acquisition, first-touch acquisition and Ads reporting. Its stated purpose has a limit worth knowing before you start. The skill is meant for reconciling credit among those views, and it is not meant for equating platform conversions with one another.